**Workspace selected, yet no way to choose a key**

In some Claude Platform organizations, picking a workspace on the Claude Console's Data retention page doesn't reveal **Encryption key** until **Standard data retention** is selected. Those same organizations are shown data retention terms following **Save** and must click **Accept**. Both additions to the permanent process of attaching a customer-managed encryption key (CMEK) apply to organizations that have legacy zero data retention, abbreviated Legacy ZDR.